Sometimes a request to Claude Fable 5.2 or Claude Mythos 5.2 must go through even though an edit to `system`, `tools`, or earlier messages fails the Claude API's prefix check. The API can discard the affected thinking blocks instead of returning a 400 error, and report every discarded block in a top-level `input_transformations` array in the response. This beta behavior needs the `thinking-binding-controls-2026-08-01` header and the value `"drop_block"` for `thinking.block_binding.prefix_mismatch_behavior`:

```json
{"thinking": {"block_binding": {"prefix_mismatch_behavior": "drop_block"}}}
```